The termination grace period of your orchestrator, or `--stop-timeout` in Docker, gives a self-hosted Claude Managed Agents (beta) worker room to exit cleanly after SIGTERM. In that window it ends an in-flight tool call and uploads changed files to a memory store. Docker's default of 10 seconds before SIGKILL should be raised to 60, or to 210 for a Python worker. `WORKER_IMAGE` is a placeholder here:

```bash
docker run --stop-timeout 60 WORKER_IMAGE
docker run --stop-timeout 210 WORKER_IMAGE   # Python worker
```

Set an orchestrator's grace period to the same number of seconds.